"Prompt engineering techniques" is a module of the Claude Academy course "Building with the Claude API", placed directly after Prompt evaluation. It opens with a lesson called Prompt engineering and then gives one lesson to each of four techniques: Being clear and direct, Being specific, Structure with XML tags and Providing examples. A quiz on prompt engineering techniques finishes the module.